Before a newsroom moves its archive-tagging agent to the newest desktop-control tool definition, a developer wants to try it in Anthropic's sample app, and she is searching the code for the place to switch versions.

In the computer use reference implementation (`computer-use-demo` in github.com/anthropics/claude-quickstarts), the web interface handles the switch in two steps. First she chooses a model that supports `computer_toolset_20260801`, such as `claude-opus-5-6`. Then she selects the toolset under **Tool Versions** in the sidebar.

The model choice matters in both directions. Claude Opus 4.7, Claude Opus 4.6, Claude Sonnet 4.6 and Claude Opus 4.5 support computer use only through the `computer_20251124` tool version, which requires a beta header. Some models, such as Claude Opus 5.5 on the Claude API, accept only `computer_toolset_20260801` and return a 400 error for earlier versions.